**Troubleshooting: finding and finishing the Claude Pro upgrade in Claude for iOS**

These entries cover points where someone subscribing to the Claude Pro plan in the Claude app for iOS may lose the path.

*"I opened the side menu, but I don't see a gear icon."*

The way into Settings sits at the bottom left once the side menu is open, and it does not always look like a gear. Your initials or your photo may be shown there instead. Tap whichever of the three appears, and you reach Settings.

*"I'm in Settings and can't tell where the subscription starts."*

Look for the card labeled "Get more Claude." Its "Upgrade" button is the entry point for subscribing to Claude Pro.

*"I tapped 'Upgrade,' but I haven't signed up yet."*

"Upgrade" only begins the process, and two steps remain after it. Tap "Get Pro plan" to choose Claude Pro, then continue to payment.

*"I tapped 'Get Pro plan.' Is that the end?"*

One step is left. The sign-up finishes when you follow the payment instructions and complete the in-app purchase, the payment made inside the iOS app.

If you are unsure where you stopped, compare your progress with the labels in order: the side menu, the gear (or initials or photo), "Upgrade" on "Get more Claude," "Get Pro plan," and finally the payment instructions.